**`managed-config.txt` as proof of a Claude Desktop policy fix**

`managed-config.txt` is the file in a Claude Desktop diagnostic report that shows whether a replaced policy has been fixed on a device. First, the user starts a new session of each type that the warning in `main.log` names. Next, the user generates a diagnostic report. If no limit from the organization's policy is missing from the Claude Code managed settings, `managed-config.txt` no longer lists the warning. Neither `main.log` nor the collector shows the recovery.